Skill triggering, meaning Claude's decision to consult a skill, depends on more than a matching description, according to the skill-creator skill in Anthropic's claude-plugins-official GitHub repository. It says, of Claude generally and with no model version named, that Claude only consults skills for tasks it can't easily handle on its own. A simple one-step query like "read this PDF" may not trigger a skill even if the description matches perfectly, because Claude can handle it directly with basic tools. Complex, multi-step or specialized queries reliably trigger skills when the description matches.